**Q: I'm new to the Claude API. When the Models API tells me what a model can do, what does a single capability look like in the data?**

Capability information for a model lives in an object called `ModelCapabilities`. Individual capabilities are reported with a small reusable object called `CapabilitySupport`, which has exactly one field:

```json
{ "supported": true }
```

The `supported` field is a boolean. A value of `true` means the model supports that capability, and `false` means it does not. The same `CapabilitySupport` shape recurs across the Claude Models API, for example for each effort level, each server tool and each thinking type, so one piece of parsing code can read all of them.